**Three streamed refusals, three outcomes**

Imagine three Claude streams that each end in a refusal. The first refusal includes a credit token, which depends on the `fallback-credit-2026-07-01` beta, and all seven SDK languages retry it. The second has no token and arrives after some output has streamed, so every language hands it back to your code. The third has no token and arrives before any output: Python, Go, and PHP retry, while TypeScript, C#, Java, and Ruby return it. These are the streaming rules of the beta client-side refusal fallback middleware.